**Who Owes What: Roles Compared Under the Code with Claude Code of Conduct**

Attendees, speakers, sponsors and volunteers at Code with Claude 2026, held in San Francisco, London and Tokyo, must agree to the same Code of Conduct. Anthropic enforces it for the length of the conference, and it is part of the Code with Claude Terms & Conditions, where capitalized terms that it does not define get their meaning. Sponsors and Anthropic staff each have obligations of their own spelled out.

| Role | Obligation |
|---|---|
| All participants | Treat everyone with respect and consideration; alert staff to a dangerous situation or to anyone in distress; comply with all requests from conference staff and venue personnel; respect the intellectual property and confidentiality designations of all sessions and materials. |
| Sponsors and their staff | Are subject to the Code; must not use sexualized images, activities or other material at any conference-associated booth, session or event; representatives are expected to behave professionally at all times. |
| Anthropic organizers and staff | Will not use sexualized clothing, uniforms or costumes, or otherwise create a sexualized environment; staff are held to the same standard as all other participants. |

The sponsor and staff rules sit alongside a general statement that sexual language and imagery are inappropriate in talks, workshops, social events, associated online channels and any other conference context.

The Code's promise of a harassment-free, inclusive experience extends to everyone. Professional traits are named explicitly: technology choices, professional background, career stage and level of experience. They appear with gender, gender identity or expression, age, sexual orientation, disability or accessibility needs, physical appearance or body size, race, ethnicity, national origin, native language, and religion or lack thereof. The list ends with "any other personal characteristic."